# Worked Example: Installing a Third-Party MCP Server for One Repository

Dana wants a third-party Model Context Protocol (MCP) server on her laptop to read the code in one project and call her code host's API for that repository. It uses the stdio transport, where the MCP client spawns the server and talks to it over stdin and stdout.

**Runtime.** Dana follows the baseline for third-party servers and runs it in a container. She picks Podman, though Docker would serve equally as an example of the pattern. She checks whether this affects the transport, and it does not: her client uses the container's stdin and stdout exactly as it would for a bare process.

**Files.** The only mount is the project directory, the one place the server is meant to work. She passes that directory explicitly in the server's configuration and leaves her home directory out. Because the server's job is to read code, the mount is read-only.

**Environment.** Her shell profile exports cloud credentials and an API token globally. A locally launched server may inherit the environment of whatever launched it, so any server she runs could potentially read those values. She stops relying on the exports and uses the per-server environment configuration in her client's config file, which lets each server see only its own credentials.

**Token.** Her account-wide personal token would work, but she does not reuse it. She creates a fine-grained access token limited to this one repository and gives it to this server alone. Should it leak, the exposure is confined to that scope and the token can be revoked.